An analyst covering retail technology keeps hearing about a European startup whose software handles buying and supplier work for very large grocers and consumer-goods makers, and she wants a plain description for her notes. The company is Duvo, an EMEA-based software startup profiled in an Anthropic case study. Duvo builds AI agents that run procurement, supply chain, and category management processes. Its customers are multi-billion-euro companies in retail and in CPG, meaning consumer packaged goods. The agents are not confined to one application. They work across each system a process touches: ERPs (the enterprise resource planning systems that hold orders and records), supplier portals, spreadsheets, email, and even phone calls. Duvo is built entirely on Claude.